Production agents increasingly run in the cloud, and the systems holding their data, tracked work and infrastructure are cloud-hosted as well, frequently remote and behind auth. Anthropic gives this as the reason production agents tend to settle on the Model Context Protocol (MCP) as their common layer. Some target systems sit in a private network, and reaching them without opening ports or publishing endpoints is done over an outbound-only connection provided by MCP tunnels in Claude Managed Agents.